**The Embat Plugin for Claude: An Overview**

Embat is a plugin listed in the Claude marketplace at claude.com/marketplace/plugins/embat. Its purpose, as the listing summarizes it, is to let users "Ask Embat about cash, debt, payments, and accounting" from within Claude. The listing carries an "Add to Claude" link.

The subjects that the plugin covers are broader than that one-line summary suggests. According to the listing, a user can query seven areas in plain language:

1. cash
2. debt
3. treasury forecasts
4. accounting
5. PSP reconciliations
6. payments
7. intercompany positions

The listing says that these questions are answered with the user's real numbers from Embat. A question about cash, for example, is answered from the figures that Embat holds for that user.

All of this runs through one entry point. The plugin lists a single tool, named `ask_tellme`. There is no separately listed tool for forecasts, payments or any of the other areas. The listing also uses the name TellMe when it describes how replies are produced and scoped.

Someone comparing marketplace plugins can therefore describe Embat briefly: it lists one tool, it covers seven kinds of financial data, it takes questions in everyday wording, and, by the listing's account, it answers them with the asker's own numbers in Embat.